# Questions and answers: Google Cloud's Agent Platform with Claude Code self-hosted runners

**Can sessions in a Claude Code self-hosted environment call the model in our Google Cloud account?**
Yes. Self-hosted environments, in public beta on Team and Enterprise plans, run cloud sessions through a runner you deploy. Configure that runner for Agent Platform, formerly Vertex AI, and its sessions call the model in your account with your credentials. Amazon Bedrock is the equivalent option for AWS.

**Does session content then stop going to Anthropic?**
No. Prompts, responses and tool results still travel in each session's event stream to `api.anthropic.com`, and the runner still gets its sessions by polling Anthropic. Both the plan requirement and the Zero Data Retention exclusion continue to apply.

**What do we prepare in Google Cloud?**
Enable the API, request model access, and create a custom role whose only permission is `aiplatform.endpoints.predict`. Attach the role to an identity with no other powers.

**Which variables does the runner need?**
These three, with your own region and project ID:

```bash
export CLAUDE_CODE_USE_VERTEX=1
export CLOUD_ML_REGION=global
export ANTHROPIC_VERTEX_PROJECT_ID=YOUR-PROJECT-ID
```

Put them with the runner's other environment variables, such as in the container spec or service unit, then restart the runner. On-demand runners take them from the workload that your `spawn-runner` hook starts.

**Can we leave the Bedrock variables in place too?**
Set exactly one provider's variables. If `CLAUDE_CODE_USE_BEDROCK` and `CLAUDE_CODE_USE_VERTEX` both reach a session, Claude Code uses Amazon Bedrock.

**How do we verify the setup?**
Start a session in the environment and have Claude run `env | grep -E 'CLAUDE_CODE_USE_(BEDROCK|VERTEX)'`. Running it in your own host shell checks the wrong process. Look for `CLAUDE_CODE_USE_VERTEX` set to `1`; no output means the variable never reached the session.